An automatic raise on a Claude Enterprise member's spend limit can show an expiry time that has already passed while the higher amount is still in force. The raise expires when the limit's next period starts, but the raised amount stays until Anthropic reverts it some time afterwards. In the Anthropic Terraform provider, that expiry is the RFC 3339 datetime `expires_at`, found in the `auto_raise` block of the `anthropic_beta_spend_limit` resource.